A student teacher preparing her first tiered lesson wants to know which mistakes to expect and what to say when she sees them. In the ELA teacher plan produced with the `k12-lesson-differentiation` skill (GitHub repository anthropics/k12-teacher-skills), that guidance sits directly after the Tier Design table, the grid that compares the Below, At and Above groups. It is one `callout` block in note style that serves as a misconception or common error watch. For each tier that needs an entry, it gives the error pattern and a teacher prompt in at most 2 sentences, so a tier without that need gets no entry. A second note-style `callout` can follow, but only for grades K–5 and only where applicable. It carries the foundational literacy flag, a warning about students who cannot read the text aloud fluently.